An operations analyst runs a scheduled script and wants it to pick up deployments that finished since its last run, without keeping a process open in between.

`events/poll` in `mcpdo`, the experimental MCP Inspector connection client, suits this. Each invocation makes a single poll and prints the occurrences along with a `cursor`, a position marker. The script saves that value and supplies it next time through `--cursor`:

```bash
mcpdo @my-server events/poll deploy.completed region:=us-west1 --cursor cur_3
```

The event name and its `key:=value` arguments can also be given as `--event-name` and `--event-arg`. Leaving out `--cursor` makes the poll begin from now. Polling needs a modern connection (`--era modern`, protocol 2026-07-28 or later) to a server that advertises the MCP Events extension; otherwise it fails with `events_unsupported`.